**Calling the Claude API directly**

Some projects want to send calls straight to the Claude API instead of embedding Claude Code's agent. In that arrangement the tool loop is either code that you write or is driven by a beta feature, the client SDK's tool runner. The Claude Agent SDK is for embedding Claude Code's agent and its agent loop; for direct API access in any of the client SDK languages, the product to use is the Claude Client SDK.